An AWS administrator at a retailer on Claude Platform on AWS keeps KMS keys in a central account, apart from the account where the Workspace lives. He wants one of those keys to encrypt the Workspace's stored data and needs the rules before he tries.

They appear in the description of `external_key_id`, the ID of a Workspace's customer-managed encryption key configuration, in the `anthropic_beta_workspaces` data source of the public beta Anthropic Terraform provider. On Claude Platform on AWS, the value for an AWS KMS key is the key's ARN. The organization's own key must be a single-Region key in the same Region as the Workspace. Since his key is outside the Workspace's AWS account, it can be attached only by updating an active Workspace.

The key is validated against the Workspace when it is attached, so a key-policy problem is reported as an error on that request.